**Deleting a kept background session on older Claude Code releases**

Before v2.1.260, Claude Code's refusal to delete a background session with unpushed worktree commits gave little to work with: the branch and commits went unnamed, and no discard option existed. Deletion is still possible on those releases if you accept losing uncommitted changes; the branch and commits are kept. A locked worktree needs Git's force flag given two times, so take the path from the refusal and run the Git removal before `claude rm`:

```bash
git worktree remove --force --force <path>
claude rm <id>
```